**Why an archived federation rule is missing from the list**

A federation rule that has been archived will not show up in a plain request for your organization's rules on the Claude API. Leaving archived rules out is the default behavior of the beta List Federation Rules endpoint (`GET /v1/organizations/federation_rules`). To see them as well, append `include_archived=true` to the query string. That boolean parameter is optional and counts as false whenever the request omits it.